The code map template of the playground skill, in Anthropic's Playground plugin, says that a map built for a specific codebase should be pre-populated with real data. That means 15-25 key components as nodes, each with a real file path, and 20-40 connections based on actual imports or calls. Layers should be logical groupings: UI, API, Business Logic, Data and External. The suggested view presets are "Full System", "Frontend Only", "Backend Only" and "Data Flow".